A workflow in Anthropic's Operations plugin (in the knowledge-work-plugins repository) needs a way to refer to a tool without fixing which product a given user has connected. One user may have ServiceNow for service management, another Zendesk, and another some different tool with an MCP server. The plugin files handle this by writing two tildes followed by the category name, in the pattern `~~category`. For service management, the result is `~~ITSM`.